"Realistic distribution and interaction shape" is one of the task-design checks in the eval-audit-and-sweep skill's audit checklist, from Anthropic's "Picking the Right Model" workshop. Its first part has Claude compare a handful of eval tasks to the user's actual production traffic or intended use case. The stated reason is that synthetic toy tasks often fail to predict behaviour on messy real inputs, and vice versa. Where the comparison shows an obvious divergence, the checklist says to name it upfront so that readers can calibrate how far the results will transfer.